**File attached to a session: how do I find its file ID and location?**

*Need both. What fields?*

Call List Session Resources, the beta Claude API endpoint `GET /v1/sessions/{session_id}/resources` for Managed Agents sessions, and look for items whose `type` is `file`. In the documented example response, such an item carries `file_id` and `mount_path`:

```json
{
  "id": "sesrsc_011CZkZBJq5dWxk9fVLNcPht",
  "created_at": "2026-03-15T10:00:00Z",
  "file_id": "file_011CNha8iCJcU1wXNR6q4V8w",
  "mount_path": "/uploads/receipt.pdf",
  "type": "file",
  "updated_at": "2026-03-15T10:00:00Z"
}
```

The sample has two different identifiers. The session resource's own `id` starts with `sesrsc_`, and the `file_id` is `file_011CNha8iCJcU1wXNR6q4V8w`. The mount path in this sample is `/uploads/receipt.pdf`.